Empty output is all that a fashion brand's engineer gets. A buyer asked Claude to check fabric stock thirty seconds ago, and the log search returned no matching line, which tempts him to treat silence as "no errors".

An absent line is a failed test. The fabric-stock MCP server is connected through an MCP tunnel in Claude Enterprise on Docker Compose, and he ran the right command inside the 2-minute window:

```bash
docker compose logs --since 2m mcp-proxy | grep "request completed"
```

A working tunnel shows a `request completed` line from `mcp-proxy`, the tunnel stack's proxy, with the connector's hostname in `request_host` and `200` or `202` in `status`. No line for the call is handled the same way as an unexpected status: he needs to find where the request failed. With several hosts or clusters, he reads the log on each.